When usage credits run out partway through its work, or billing setup hasn't been completed, Claude Code's PR Steward pauses on the GitHub pull request. An Owner of the Claude organization clears the pause by adding credits, raising the spend limit, or completing the billing steps that PR Steward's comment describes. The next push or comment then gets it working again. The notice opens with `PR Steward is paused on this pull request` and names the cause.